An analyst at a chain of fitness studios charts staff logins for one franchise. Using a key restricted to that franchise's organization, he finds no copied sign-ins for the months before December 2026 and suspects a paging bug.

The gap is expected. The Compliance API Activity Feed records sign-ins, sign-outs, and some setting changes once for the parent organization, and it adds a copy for each linked organization involved. Those copies are not backfilled, so anything that happened before December 2026 has none.

For the older months, he should query `GET /v1/compliance/activities` with a key for the parent organization and omit `organization_ids[]`, which reads the original activities. A `created_at.lt` filter bounds the time window. That history has its own limit, because recording begins when the Compliance API was first enabled.